**`plugin install`, `claude plugin marketplace add` and `/reload-plugins`: dependency handling**

In Claude Code 2.1.117 (April 22, 2026), `plugin install` run on an already-installed plugin began installing any missing dependencies instead of stopping at "already installed". The same release made `claude plugin marketplace add` auto-resolve missing dependencies from configured marketplaces. Two days earlier, Claude Code 2.1.116 (April 20, 2026) had made `/reload-plugins` and background plugin auto-update auto-install missing plugin dependencies from marketplaces the user had already added.